**When a web agent stops targeting elements by reference**

Suppose a feed redraws itself on every scroll, and an agent running Claude Opus 5.5 begins taking screenshots and clicking viewport coordinates instead of naming elements. That switch is the fallback for pages where stable references might be unavailable, a group that also covers virtualized lists and canvas-rendered interfaces. It happens because element references (identifiers for page elements) are offered only on a best-effort basis in Claude's browser use tool, `browser_toolset_20260801`.